**When the platform waits on the developer's server**

In the `requires_action` state, Claude Managed Agents waits for the developer's own server. That follows from how custom tools work: the definition supplies a name and a JSON schema, and the real work happens on the server. When an `agent.custom_tool_use` event arrives, the server replies with a `user.custom_tool_result` event. Anthropic's Research Desk workshop splits this lesson over two stubs. TODO(workshop-7) writes the reply, and TODO(workshop-4) earlier defines the tool being called, the head of research's `dispatch_analysts`.